Which requests fall under the data handling terms for async tools in Claude Managed Agents? The beta feature, which lets an agent answer messages while tools run, lacks zero data retention (ZDR) eligibility unless the setup is self-hosted Managed Agents under Legacy ZDR, and it lacks HIPAA eligibility altogether. Those terms apply to three endpoints:

- `/v1/agents`
- `/v1/sessions`
- `/v1/environments`